`AnalyticsChatMetrics`, `AnalyticsClaudeCodeMetrics`, `AnalyticsCoreCodeMetrics`, `AnalyticsCoworkMetrics` and `AnalyticsDesignMetrics` are objects in the Claude platform's organization Analytics API. Each one holds activity metrics for a single user on a given day. `AnalyticsChatMetrics` covers Claude.ai, `AnalyticsClaudeCodeMetrics` covers Claude Code, `AnalyticsCoreCodeMetrics` covers core Claude Code activity, `AnalyticsCoworkMetrics` covers Cowork, and `AnalyticsDesignMetrics` covers Claude Design.